Sofia, an on-call engineer, is building a health check for the Google Cloud KMS key her company uses with Claude on Google Cloud's Agent Platform. Her first draft turns green whenever no error message is present.

The Claude API's beta Google-managed project data controls don't support that rule. For a region whose `cmek` (customer-managed encryption key) status is `active`, `error` says why Google Cloud KMS refused the region's latest use of the key. A `null` means there is no refusal to report, and it does not mean that the key works.

Two RFC 3339 timestamps add context. `last_checked_at` is when the region last got a successful answer from Google Cloud KMS for the key, or `null` when it has none to report. `validated_at` is when the status last became `active`. She shows all three, read from `GET /v1/organizations/providers/google/projects/{project_number}/data_controls` with `anthropic-beta: google-managed-data-controls-2026-09-01`.